**Why a pptxgenjs deck shows Office's stock palette**

Scheme colors in a freshly written `pptxgenjs` deck resolve to Office's stock palette, because the library has no way to write theme colors. The pptx skill in `anthropics/skills` closes this gap with a second step that follows `await pres.writeFile({ fileName: "deck.pptx" })`. That step also acts as a check: on finding a scheme color in a hex-only option, it throws an error naming the problem and leaves the file untouched, and the script must be corrected and rebuilt. The call is `await applyTheme("deck.pptx", THEME)`, where `THEME` holds the deck's colors.